**I'm new to all this and keep seeing Windows-MCP mentioned. What does it actually sit between, and what kind of work can an agent do with it?**

Windows-MCP sits between large language models (LLMs) and the Windows operating system. It is an open-source project that runs as an MCP server, and its Claude marketplace listing describes that role as bridging the gap between the model and the OS. With the bridge in place, an AI agent can carry out tasks on Windows. The listing names four kinds: navigating files, controlling applications, interacting with the user interface (UI) and QA testing. It ends that list with "and more", so these four are examples and do not mark the limit.